# Design note: a meeting summary endpoint on the Claude API

**Purpose.** The UI needs insights and risks extracted from meeting transcripts that are stored in a database. The service is written in TypeScript and uses the Anthropic SDK.

**Approach.** No new kind of request is needed. The `messages.create` call that works in a standalone script also powers a product feature once it is wrapped in a route handler, the server function that answers the endpoint's requests. The handler does four things:

1. It reads the transcript from the database.
2. It sends the transcript to Claude with a system prompt, the instruction text that shapes Claude's behavior.
3. It saves the result back on the row.
4. It returns the result to the UI.

**Request.** With `client` created by `new Anthropic()` and `transcript` holding the text from step 1:

```typescript
const response = await client.messages.create({
  model: "claude-sonnet-5",
  max_tokens: 2048,
  system: "extract insights and risks",
  messages: [{ role: "user", content: transcript }],
});
```

The three settings that every call specifies are present. `model` names the Claude model that does the work, `max_tokens` caps how long the summary can be, and `messages` carries the conversation. Entries in `messages` are objects with a `role` (`user` or `assistant`) and a `content`. This feature needs one `user` entry containing the transcript.

**Response handling.** Step 3 has to account for the shape of the reply. `response.content` is an array of blocks and not a string. A plain text reply normally has one `text` block, yet Claude can also return multiple blocks covering text, tool calls and thinking. The handler therefore picks out the blocks of type `text` and stores their text on the row.